**Our team is on the Anthropic-managed Google Cloud offering. How does the enrollment URL request authenticate there?**

It uses a gcloud application-default access token, passed as a Bearer token. The Google Cloud (Anthropic managed) example for the Create Enrollment URL endpoint of the beta User Profiles API is:

```bash
curl https://claude.googleapis.com/v1/projects/$ANTHROPIC_GOOGLE_CLOUD_PROJECT/locations/global/claudeOrganization/invoke/v1/user_profiles/$USER_PROFILE_ID/enrollment_url \
    -X POST \
    -H 'Content-Length: 0' \
    -H 'anthropic-version: 2026-10-21' \
    -H "Authorization: Bearer $(gcloud auth application-default print-access-token)"
```

The URL holds your Google Cloud project and the user profile's `uprof_...` ID, and the body is empty, hence `Content-Length: 0`. As for purpose, this endpoint creates a link that sends the profile's end customer to the Verification Portal from Claude Platform on AWS, and on the Claude API an action URL is created instead.